**`active_seconds` in a Managed Agents usage snapshot**

`active_seconds` is an optional number (format `double`) in `BetaManagedAgentsSessionUsageSnapshot`, the snapshot of a session's cumulative usage in the beta Claude Managed Agents API. It gives the cumulative time, in seconds, during which at least one of the session's threads had running status. When concurrent threads overlap, the shared time is counted once. The session's runtime cost is priced on this duration.

```
active_seconds: optional number
```